# Skill, command, subagent or workflow: comparing Claude Code extensions

Four directories under a project's `.claude/` folder add reusable behavior to Claude Code. They differ in file format and in how they run.

| Directory | One unit is | How it runs |
|---|---|---|
| `.claude/skills/` | a folder with `SKILL.md` and supporting files | `/skill-name`, or when Claude matches the task to it |
| `.claude/commands/` | a single prompt file | `/command-name`, or when Claude matches the task to it |
| `.claude/agents/` | a Markdown file with `name` and `description` frontmatter | in its own context window, invoked by you or Claude |
| `.claude/workflows/` | a `.js` script | as a `/<name>` command |

A reusable prompt fits a skill. Commands cover similar ground, with `.claude/commands/deploy.md` running as `/deploy`, but a new one should be written as a skill, since skills can include reference docs, templates or scripts with the prompt.

Parallel work or an isolated task fits a subagent. Each subagent has a system prompt and tool access of its own, and may be given its own model.

A job that needs many subagents working in coordination fits a dynamic workflow, which is a script that the runtime executes to spawn and coordinate them. Workflows load at startup when workflows are on. To add one, ask Claude to write the workflow, then run `/workflows` in the session and save it to `.claude/workflows/`.